**Where did `betas` go on `Anthropic.ModelListParams` in TypeScript?**

It was removed. The Claude TypeScript SDK for API version `2026-10-21` (`@anthropic-ai/sdk` 1.0.0) defines both `Anthropic.ModelListParams` and `Anthropic.ModelRetrieveParams` without a `betas` property, because the non-beta Models methods don't take beta names anymore.

Listing models with beta headers now goes through the beta namespace:

```typescript
// Before
const page = await client.models.list({ betas: [beta] });

// After
const page = await client.beta.models.list({ betas: [beta] });
```

The argument object is unchanged, with `beta` standing for your beta name. Retrieval follows the same pattern on `client.beta.models`. One side effect to account for is the result type, which becomes `BetaModelInfo` in place of `ModelInfo`.